Someone adding your connector in Claude may reach your permission screen, read which client wants access to their account, and refuse. In the beta flow for signing up with Claude from a connector, your server reports that refusal with a redirect. The target is the `redirect_uri` that Claude supplied in its authorization request, the `state` is Claude's value from that same request, and the error parameter is `error=access_denied`.